**I keep mixing these up. In Claude Managed Agents, what do I send to approve a tool, and what do I send to hand back my own tool's output?**

They are two different events with two different ID fields. A permission request gets a `user.tool_confirmation` that names the call in `tool_use_id`. The output of a custom tool, which your client supplies, goes back as a `user.custom_tool_result` that names the call in `custom_tool_use_id`. When the call came from a subagent, the server routes either event to the correct session thread automatically. An approval in Python, for this beta API, looks like this:

```python
client.beta.sessions.events.send(
    session.id,
    events=[{"type": "user.tool_confirmation", "tool_use_id": event_id, "result": "allow"}],
)
```